Ifeoma Suarez runs a support agent for a furniture retailer, and it keeps saved notes about shipping rules. One note describes a courier the company no longer uses. She wants that single note gone while every other note stays where it is.

Her agent's notes are memories held in a memory store on the Claude API, and the beta Delete a Memory endpoint removes exactly one of them. The request uses the HTTP `DELETE` method on a path that names both the store and the memory:

```
DELETE /v1/memory_stores/{memory_store_id}/memories/{memory_id}
```

She substitutes the store's ID and the ID of the courier note, then sends the request. Because the path ends in one memory's ID, the call targets only that memory. On success, the API answers with a confirmation object whose `type` is `"memory_deleted"`.